**Can I read a Managed Agents session's events without holding a stream open?**

*I only want a quick script that dumps what has happened in a Claude Managed Agents session. A live stream feels like overkill. Is there a plain request for this in TypeScript?*

Yes, you can poll. The TypeScript SDK has a beta `list` method beside the streaming one. Pass it the session ID and loop over the `data` array of the result. Every event there has a `type` and an `id`.

```typescript
import Anthropic from "@anthropic-ai/sdk";

const client = new Anthropic();

const events = await client.beta.sessions.events.list(session.id);
for (const event of events.data) {
  console.log(`${event.type}: ${event.id}`);
}
```

Here `session` is a session you already created, and the script prints one line per event.